A CMS.gov or KFF summary page is the wrong result when the fraud-detection skill in Anthropic's healthcare plugin crawls state Medicaid policy. The crawl wants the state Medicaid agency's own index of provider manuals or policy guidelines. To reach it, Claude fills a state's name into the query `<state name> Medicaid provider manual policy guidelines billing site:.gov` and runs a web search. This index-discovery step is set out in the skill's `state-policy/CRAWL.md` file.